A father helping his daughter through bar season asks her whether following the plan to the letter means she will pass, and whether the subjects it emphasizes are the ones that will appear. She built the plan with the study-plan skill from the law-student plugin in Anthropic's claude-for-legal repository, and the skill answers no to both questions.

It states that it does not guarantee a pass: "The plan is a scaffold. The work is on you." It also states that it does not predict the exam. Cram mode, the compressed plan that favors high-yield topics over full coverage, relies on historical subject frequency, and high-yield does not mean guaranteed to be tested. For that reason the skill tells Claude to flag any claim that something is definitely on the exam with this marker:

```
[UNCERTAIN — past frequency is not a prediction]
```